The Standalone tag in Claude's Settings > Design systems marks design systems that were built in standalone Claude Design (claude.ai/design) and haven't been migrated yet. Claude can't use them in conversations while they carry it. They don't have to be rebuilt, because they can be migrated into Claude. The standalone version is closing. Design systems in Claude are in beta on Pro, Max, Ultra, Team and Enterprise plans and unavailable on Free.